Packaging steps that strip or rewrite programs change a file's contents, and that isn't allowed for the programs preinstalled on Linux hosts for Claude Desktop's SSH remote sessions. An administrator who packages them for distribution has to switch such steps off. The rule applies to both programs under `/usr/libexec/claude-desktop-ssh`, the remote server (SSH helper) and Claude Code, and each must remain identical to the copy that was downloaded.